Students using an exam-prep app ask questions in Hindi and Bengali and expect fast answers, while the founders watch every expense. Since all Claude models work in multiple languages, which one should they use?

The approach is to compare model tiers and balance multilingual quality against cost and latency. Zero-shot scores on Global-MMLU, a test set covering 42 languages, show how much of its own English score each model keeps:

| Language | Claude Opus 5.6 | Claude Sonnet 5.6 | Claude Haiku 5.5 |
| --- | --- | --- | --- |
| Hindi | 99.2% | 98.8% | 96.6% |
| Bengali | 98.8% | 98.0% | 95.4% |

These figures compare languages within a model and should not be used to rank models. Gaps under about 1 percentage point are measurement noise, and all scores use adaptive thinking at the `max` effort level. The founders should try candidate models on their own Hindi and Bengali questions and weigh the results against price and response time.